Some hiring decisions rest on judgment and not on a fact, and spelling out such a reason gives the rejected applicant something arguable. In those cases a decline is better kept kind and general. A compliment is no exception to the separate ban on off-limits topics either: Claude is told that no reason, however flattering, may touch an item on the off-limits list. Both instructions are part of the hiring-screener skill that Anthropic ships in its Small Business plugin.